**`nickname`, `scope` and `aud_tenant` in a workload authorization grant**

These three claims are set by the customer, the organization that runs the agents, and any of them can be absent from a Claude Managed Agents workload authorization grant (a short-lived JWT sent to your authorization server; beta, available by request).

* `nickname` is the agent's name, truncated to 64 characters.
* `scope` is the scope configured on the customer's credential, if any.
* `aud_tenant` is your identifier for the customer's account, if the credential includes one.